**Decision guide: where a Zoom Virtual Agent request goes**

The `build-zoom-virtual-agent` skill, part of the partner-built Zoom plugin for Claude in anthropics/knowledge-work-plugins, is background reference for four kinds of Zoom Virtual Agent work: web campaign/chat embeds, Android WebView wrappers, iOS WKWebView wrappers, and knowledge-base sync with custom API ingestion. Its routing guardrail tells Claude which file or companion skill fits a given request. To "chain" means to use another of the plugin's skills together with this one.

**Is the request only about a website bot embed and campaign controls?** Claude stays on the web platform sub-skill, `web/SKILL.md`.

**Does the user want a native mobile wrapper around web chat?** Claude routes to `android/SKILL.md` or `ios/SKILL.md`. These two files and the web file are the skill's three platform sub-skills.

**Is the user implementing Contact Center app surfaces inside the Zoom client?** Claude chains with the contact-center skill.

**Does the work need backend knowledge-base CRUD (create, read, update, delete) or automation scripts?** Claude chains with two skills, rest-api and oauth.

Apart from the guardrail, the skill has a chaining list that names four companion skills and what each one supplies:

| Companion skill | Used for |
|---|---|
| contact-center | Contact Center app/web/mobile patterns |
| oauth | OAuth app setup and tokens |
| rest-api | API workflows for knowledge-base automation |
| webhooks | Event-driven backend follow-up |

The webhooks skill appears in the chaining list but in none of the four guardrail rules.